Getting an AI use policy drafted and signed in a week, beginning with an easier way of collecting staff input, is one of the things Anthropic teaches nonprofit admins. The policy fits on one page and follows a template that sets out which uses are encouraged, which are off-limits and which require asking first. Both the template and the one-week approach appear in the on-demand webinar "Claude for Nonprofits: An Admin's Guide to Data Handling and AI Policy".